`httpx2` and `httpx` are separate packages, even though `httpx2` is an API-compatible fork of `httpx`. The Anthropic Python SDK sends its requests with `httpx2`, and that has two practical effects. First, the `http_client` argument must be an `httpx2` client, and a client from `httpx` raises a `TypeError`. Second, tracing and mocking tools that patch `httpx` itself don't see the SDK's requests by default. The SDK's own `DefaultHttpxClient` is a valid value for the argument:

```python
from anthropic import Anthropic, DefaultHttpxClient

client = Anthropic(
    http_client=DefaultHttpxClient(proxy="http://my.test.proxy.example.com"),
)
```